Out of habit, a DevOps engineer restricts every access key he creates to a list of permissions. He is making one so Claude can work with issues at `your-domain.atlassian.net`, and he is about to create a token with scopes or use a service account token.

For the Claude Tag **Jira & Confluence** entry, he must create the API token without scopes. Atlassian accepts tokens with scopes, including service account tokens, only at its `api.atlassian.com` gateway and not at a site's own hostname. The **Jira & Confluence** entry sends its token to the site's hostname, so it can't use them. He limits Claude's reach another way, with a dedicated Atlassian account added only to the right Jira projects and Confluence spaces. If his organization requires tokens with scopes, he skips that entry and connects through the gateway with a custom connector inside a new bundle.